Before merging a new startup step, the developer of an insurance-quote chatbot wants a test listing every way the step could be refused. The step primes the Claude API prompt cache by sending the long underwriting guide with `max_tokens: 0`, which writes the cache and generates no reply.

Five combinations make such a request fail with `invalid_request_error`:

1. It is placed inside a Message Batches request.
2. `tool_choice` forces tool use with `{"type":"any"}` or `{"type":"tool"}`.
3. `output_config.format` is set.
4. `thinking.type: "enabled"` (extended thinking) is set.
5. `stream: true` is set.

The test can assert that the warm-up payload has none of these. It should not ban `thinking` or `output_config` outright: for adaptive-thinking traffic, the warm-up is supposed to send the same `thinking` and `effort` values as the real quote requests, and `effort` is set in `output_config`.